Tokens are typed differently on create and on update for MCP OAuth credentials in Claude Managed Agents vaults. A Go program creating a credential writes `AccessToken: "xoxp-..."` and `RefreshToken: "xoxe-1-..."` as bare strings. When it rotates the credential, both tokens are wrapped in `anthropic.String`, and the expiry (`newExpiry`, a `time.Time`) uses `anthropic.Time`. The beta types for rotation are `anthropic.BetaManagedAgentsMCPOAuthUpdateParams` and, for the nested `Refresh` field, `anthropic.BetaManagedAgentsMCPOAuthRefreshUpdateParams`.

```go
auth := anthropic.BetaVaultCredentialUpdateParamsAuthUnion{
    OfMCPOAuth: &anthropic.BetaManagedAgentsMCPOAuthUpdateParams{
        AccessToken: anthropic.String("xoxp-new-..."),
        ExpiresAt:   anthropic.Time(newExpiry),
        Refresh: anthropic.BetaManagedAgentsMCPOAuthRefreshUpdateParams{
            RefreshToken: anthropic.String("xoxe-1-new-..."),
        },
    },
}
```